**Finding lots for tax-loss harvesting in TRES Finance**

Tax-loss harvesting starts from locating tax lots whose unrealized gains are negative. The same lot-by-lot view also supports verifying FIFO or LIFO (first-in-first-out, last-in-first-out) ordering, auditing at the lot level, testing impairment (ASC 350), reporting fair value (ASU 2023-08) and meeting IFRS (IAS 38). When a user of the TRES Finance plugin for Claude Code has any of these goals, the catalog of its tres-report-advisor skill lists them under the TRES Finance report called Cost Basis Stack Per Wallet.